A travel-booking app uses a main agent that delegates hotel reservations to a helper agent. The developer watches only the main event stream. Reservation approvals show up there at once, but after he allows one, he never sees what the call returned.

In Claude Managed Agents (beta, header `managed-agents-2026-04-01`), the helper is a subagent with its own thread, and each thread has a stream. In a multi-thread session with async tools, a subagent's call that waits on you reaches the primary thread's stream immediately. A result that the server writes for that call goes somewhere else: it appears on the subagent's stream.

His app can keep using the primary thread's stream to learn which reservations need an answer. To show what an allowed reservation call returned, it has to read the subagent's stream as well.